**Compatibility table: structured outputs by Claude model family**

Use this table before pointing schema-dependent code at a model. "Structured outputs" means JSON outputs, which hold Claude's reply to a schema through `output_config.format`, and strict tool use, which holds tool inputs to their schemas through `strict: true`.

| Family | Supported versions | Earlier versions also supported | Condition |
|---|---|---|---|
| Claude Opus | 5.6, 5.5, 5, 4.8 | 4.7, 4.6, 4.5 | |
| Claude Sonnet | 5.6, 5.5, 5 | 4.6 | |
| Claude Haiku | 5.5, 4.5 | | |
| Claude Fable | 5.2, 5.1, 5 | | Unavailable in a CMEK organization |
| Claude Mythos | 5.2, 5.1, 5 | | Unavailable in a CMEK organization |

**Reading the last column.** For an organization that uses CMEK, Claude Fable and Claude Mythos models offer neither strict tool use nor JSON outputs. Requests to those models from such an organization should carry no `strict` flag and no `output_config.format`, and the application checks the returned output in its own code.

**Once the model qualifies.** A developer who wants JSON back from, say, Claude Haiku 5.5 or Claude Opus 4.8 has two routes. Calling `client.messages.parse()` is the recommended one, since the SDK validates the response against the schema automatically. Calling `messages.create()` directly also works, with the schema supplied through `output_config: {format: {...}}`.

**An example of using the table.** A team runs bulk tagging on Claude Haiku 4.5, drafts on Claude Sonnet 4.6 and final review on Claude Opus 5. All three appear above, so each stage can request schema-bound JSON. If the same team added Claude Mythos 5.1, it would first need to know whether its organization uses CMEK.